**Q: Could you give me a concrete picture of how an end user would use an MCP prompt? The idea of "templates on a server" feels abstract.**

Claude Academy's example of a document-management MCP (Model Context Protocol) server makes it concrete. That server defines a prompt, meaning a pre-built set of messages for Claude, with the name `format` and one parameter, `doc_id`. In the example, it works as a command: the user types `/format doc_id`, supplying the id of a document, to have that document reformatted into markdown syntax. It applies to any document. The user never writes out the formatting instructions, because the server author has already put detailed instructions for Claude into the prompt, and the id is inserted into that text.